The commit message that Claude writes for a finished change in Claude Code comes from the session's conversation, and it is visible to everybody with a view of the pull request. That is why a change built together with Claude should be shipped from the session where the work happened. Stay in that session, rather than opening a fresh one, when you run the `/ship` command.